**Q: I'm new to Claude. If my file isn't one of the types on Anthropic's list, is there any other way to get Claude to see it?**

There may be. After listing the file types that Claude can understand, including documents, spreadsheets, presentations, images, data and config files, notebooks and code, Anthropic's Claude product overview page adds: "You can also use Connectors to view additional files." Connectors are how Claude links to other tools, databases and applications. The overview doesn't spell out which additional files they open up, but the Connectors page shows whether the service you want to use is available.